Leaving the message history untouched does not guarantee a cache read on the Claude API. A conversation can lose its cached prefix because the caller reworded a tool definition, revised the system prompt, or asked for a different output format through structured outputs. Adjusting the thinking configuration, the `speed` setting, or `effort` does it as well. All of these count as cache-invalidating changes in Claude prompt caching.